**Q: I learn best from a finished example. Does plugin-dev's agent generation template show a complete agent, and when is that agent meant to run?**

The first worked example in the AI-Assisted Agent Generation Template, part of the plugin-dev plugin for Claude Code, is a sample code review agent named `code-quality-reviewer`. It is saved as `agents/code-quality-reviewer.md`, and its frontmatter includes these settings:

```markdown
name: code-quality-reviewer
model: inherit
color: blue
tools: ["Read", "Grep", "Glob"]
```

Its body lists two scenarios under "When to invoke". The first is proactive review: the assistant has just written or modified code, such as an authentication feature, and runs a review before declaring the task done. The second is an explicit request from the user to review the recent changes for issues.